**"Plugin archive integrity check failed"**

Claude Code reports this error when it refuses to install a plugin because of a digest mismatch. It applies when the plugin's marketplace entry pins an `archive` source to a `sha256` digest and the downloaded file's digest differs from the pinned value. The `sha256` pin is a separate mechanism from the commit SHA pin in the `claude-community` catalog, which selects the git commit to check out.